**Where does the model name go when I use Claude through `IChatClient` in C#? I'm used to putting it in `MessageCreateParams`, and I also want function invocation switched on.**

Pass the model name to `AsIChatClient`. In the Anthropic C# SDK, that method exposes an `AnthropicClient` as an `IChatClient`, the interface from `Microsoft.Extensions.AI.Abstractions`. Chain `AsBuilder`, `UseFunctionInvocation` and `Build` after it to add function invocation:

```csharp
using Anthropic;
using Microsoft.Extensions.AI;

AnthropicClient client = new();

IChatClient chatClient = client.AsIChatClient("claude-opus-5-6")
    .AsBuilder()
    .UseFunctionInvocation()
    .Build();
```

To send a prompt, call `await chatClient.GetResponseAsync(prompt, options)`, where `prompt` is your text and `options` is a `ChatOptions` object. Tools go in the `Tools` property of those options. Remember the `using Microsoft.Extensions.AI;` line.